**Can Anthropic notify my server when our own encryption key stops working with Claude?**

Yes. Organization webhooks on the Claude API (beta) include two event types for customer-managed encryption keys (CMEK). The Admin API's name for such a key is "external key", which explains the prefix:

- `external_key.failed` is sent when your key management service (KMS) keeps refusing Anthropic's use of a key. Typical causes are someone disabling the key or removing Anthropic's access to it.
- `external_key.recovered` is sent when Anthropic has already sent `external_key.failed` and the key then works again when Anthropic uses it.

An endpoint receives the event types listed in its `enabled_events`, so include both when you create or update it under `/v1/organizations/webhooks`.